Modifying a file that lives inside a git submodule adds nothing to the list of changes Claude Code reads from git for review. The submodule shows up only once it points to a different commit, and at that point it takes one entry with no file-by-file breakdown. This is how the `/diff` command handles submodules in the changes it gets from git.